**Q: How do I apply a template to Zoom Phone common areas, and how do I change a common area's PIN?**

These are two separate calls in the Phone API reference of the partner-built Zoom plugin in Anthropic's knowledge-work-plugins repository.

```
POST  /phone/common_areas/template_id/{templateId}
PATCH /phone/common_areas/{commonAreaId}/pin_code
```

The POST request applies a template to common areas, and its operation ID is `ApplyTemplatetoCommonAreas`, with a lowercase "to" in the middle. Its path identifies the template, after the literal segment `template_id`, and contains no common area ID. The PATCH request updates the PIN code of one common area, identified by `{commonAreaId}`, and its operation ID is `UpdateCommonAreaPinCode`.